A help request lands with Noor, an IT administrator: a developer's agent lists the analytics tool server as added, yet it shows as failed, and three restarts of the server changed nothing. The developer attached the result of a `setMcpServers()` call in the TypeScript Agent SDK, where `errors` reads:

```text
Blocked by enterprise managed policy
```

In a `McpSetServersResult`, this value means that policy refused the MCP (Model Context Protocol) server, and it does not describe a connection failure. The symptoms are easy to confuse, because the server is in `added` and has a `failed` row in `mcpServerStatus()`, just as a server that couldn't connect does. The error text is what tells them apart. The developer was right to come to Noor, since the next step for this message is to ask an administrator which policy blocks the server.